# Worked Example: A Three-Step Prompt Chain for a Medical Paper

Prompt chaining divides a complex task into smaller sequential steps, each with a prompt of its own. One prompt handles one stage, and its output feeds into the next instruction. Anthropic's "Best practices for prompt engineering for 2026," published November 10, 2025, notes that chaining cannot be implemented in a single prompt. The article demonstrates it with a research summary.

**Prompt 1 produces a draft.**

```
Summarize this medical paper covering methodology, findings, and clinical implications.
```

**Prompt 2 checks the draft.**

```
Review the summary above for accuracy, clarity, and completeness. Provide graded feedback.
```

**Prompt 3 revises it, using the output of the second step.**

```
Improve the summary based on this feedback: [feedback from step 2]
```

A chain like this is typically run through a workflow or programmatically. A person can also run it by hand, supplying each prompt after the previous response arrives.

The cost is time. Chaining needs multiple API calls, so latency rises. In exchange, each individual task becomes easier, and the article says that this often dramatically improves accuracy and reliability for complex tasks.

Five conditions make chaining appropriate, in the article's account: a complex request needs breaking into steps, iterative refinement is needed, the analysis has multiple stages, intermediate validation adds value, or a single prompt produces inconsistent results. The medical paper chain shows two of these directly. Its second prompt is a validation step placed between draft and final text, and its third prompt refines the draft.